A perfume commercial in three segments can build its story around where the subject looks, what the subject does with a prop, or when the product appears. The eyes can move from off-camera to the lens and stay there with a slight smile; a crystal can go from between the teeth to cracked to gone; the bottle can go from absent to entering the frame to held with a readable label. These are the gaze, prop-interaction and product arcs given as examples in the QuickDesign skill's `narrative-arc.md`, which says to pick only one.